An outdoor gear shop generates tent and backpack descriptions with an agent that reads manufacturer websites. The developer also wants the grading step to open those same pages and confirm each listed weight. She adds the manufacturers to the site list, yet the grader never visits one.

Her shop uses an outcome-driven session on Claude Managed Agents (beta, header `managed-agents-2026-04-01`). The grader in such a session runs without `web_search` and `web_fetch`, whatever the web tool settings say. Adding hosts to `allowed_domains`, removing them from `blocked_domains`, or changing `max_content_tokens` or `user_location` does not give the grader either tool.

Those settings still shape what the agent writing the descriptions can search and fetch, so the manufacturer list remains useful there. The grading step should be planned on the understanding that the grader cannot run a web search or fetch a page with these tools.